To move a below-level student from an observation toward its meaning, a science worksheet can ask "What changed? What stayed the same? What do you think caused that?" To help with a claim-evidence-reasoning (CER) answer, it can offer the frame "I claim ____. My evidence is ____. This supports my claim because ____." To draw on earlier learning, it can ask "Remember when we figured out [prior concept]? How might that help explain what you're seeing now?" All three appear among the acceptable scaffolds in rule R4 of Anthropic's `k12-lesson-differentiation` skill for science.